A quiz generator for corporate training vendors runs Claude on Vertex AI. Its developer writes a signup hook meant to register each vendor with Anthropic, points it at the Vertex AI setup, and can't find any route to call.

No such route exists there. User profiles, the records that let requests be attributed to an end customer, are managed through `/v1/user_profiles`, and Amazon Bedrock, Vertex AI and Microsoft Foundry all lack those endpoints. The hook has to create the profiles in a Claude API organization instead. For Vertex AI and Bedrock traffic, an organization on Claude Platform on AWS also works.

Before the quiz generator sends any profile ID, its Google Cloud project must be linked to the organization holding the profiles. A successful Vertex AI response doesn't confirm that the ID matches a profile. On Foundry, attribution covers only deployments hosted on Anthropic.